"The anatomy of effective commerce agents" is a blog post at claude.com/blog/the-anatomy-of-effective-commerce-agents. It explains the design decisions behind anthropics/commerce-agents, the GitHub repository that holds two agents built on Claude: a shopping agent that a business embeds in its app for customers, and a merchant agent that staff use to run the back office.